**Q: I'm new to Claude for Legal and see instruction files in two different places inside each plugin. How do they relate?**

Every plugin in Anthropic's anthropics/claude-for-legal repository ships with two layers of instruction, and each has its own job.

The first is `<plugin>/skills/<skill>/SKILL.md`. It describes, step by step, what one specific skill does, and the repository's contributing guide calls it the narrow, task-specific scaffold.

The second is `<plugin>/CLAUDE.md`. It holds the shared guardrails and the practice profile, and it acts as the wide, plugin-level safety net.

So a SKILL.md belongs to a single skill, while the CLAUDE.md sits at the top of the plugin. The guide's design principle is that the SKILL.md encodes the right behavior and the CLAUDE.md guardrails catch what it missed.